**Project retention supersedes chat retention (Claude Enterprise)**

Custom data retention periods set for projects supersede the custom retention periods set for any chats on a Claude Enterprise plan. Each period defines how long Claude stores that kind of data after its last activity: the last update for a project, the last message for a chat. An Owner or Primary Owner configuring both should know that the project period is the one that takes precedence.